**Where a company-wide rollout begins**

Nadia, an operations director at a logistics firm, has been told to get Claude into the hands of six departments. Her notes are a jumble of login questions, training ideas and a draft announcement email, and she can't tell what comes first.

The Claude Enterprise Administrator Guide gives her an order. It splits a Claude Enterprise deployment into four phases:

1. Technical Setup
2. Change Management & Launch
3. Enablement & Training
4. Scaling Adoption

Her login questions belong to the first phase, and the announcement belongs to the second. The technical configuration steps should be finished before Claude is launched to the organization, so Nadia holds the email until that work is done. The guide also covers access controls for Claude.ai and Claude Code, configuration options, and seat management.